**Starting `529` retries more slowly in Claude Code**

After the API returns a `529` overloaded error, Claude Code's retry backoff begins at 500 milliseconds. When the API is at capacity, a larger starting value stretches the retries across more time, and the highest accepted value is 32000. On Claude Code v2.1.292 or later, the setting is `CLAUDE_CODE_OVERLOADED_RETRY_BASE_DELAY_MS`:

```bash
export CLAUDE_CODE_OVERLOADED_RETRY_BASE_DELAY_MS=10000
```

Two situations ignore it: sessions with `CLAUDE_CODE_RETRY_WATCHDOG` equal to `1`, and rejected requests that went out in fast mode.